Code execution results showing up next to search blocks indicate that Claude searched the web from code it wrote, not directly. This is dynamic filtering in the Claude API's web search tool, available on Claude 4.6 and later models and Claude Mythos Preview with `web_search_20260209` or a later version:

```json
{"type": "web_search_20260318", "name": "web_search"}
```

To trace a nested search back to the code execution call that ran it, read the `caller` field carried by its `server_tool_use` and `web_search_tool_result` pair. Dynamic filtering is not offered on Microsoft Foundry or on Claude Models on Google Cloud (Google managed).